**Compacting a tool runner conversation at 100,000 tokens**

To keep a 100,000-token compaction threshold after upgrading the Anthropic Python SDK to version 1, move the number from the old `context_token_threshold` key of `compaction_control` into an `input_tokens` trigger. Any value of 50,000 tokens or more is allowed. The trigger belongs to a `compact_20260112` edit under `context_management`, and the call needs `betas=["compact-2026-01-12"]`. Server-side compaction also offers `pause_after_compaction` and custom `instructions`.

```python
# Before
runner = client.beta.messages.tool_runner(
    ...,
    compaction_control={"enabled": True, "context_token_threshold": 100_000},
)

# After
runner = client.beta.messages.tool_runner(
    ...,
    betas=["compact-2026-01-12"],
    context_management={
        "edits": [
            {"type": "compact_20260112", "trigger": {"type": "input_tokens", "value": 100_000}}
        ]
    },
)
```